Block unmanaged apps and Block all mobile apps, the two block options of Claude's Mobile app restriction setting (Team and Enterprise plans), both cover Claude in mobile browsers on phones and tablets. Starting December 9, 2026, restrictions that already exist also cover mobile browsers, and admins don't need to do anything. The browser coverage has gaps: some mobile browsers can't be detected and aren't blocked, and a few parts of Claude, such as Claude Design, still open in a mobile browser.